Anthropic-written objects in a customer-owned Amazon S3 bucket for Enterprise Frontier Safeguards (EFS, in beta) should stay as they are. The rule covers leftovers under `slab/`, `slab-manifest/`, and `media/` while a workspace uses the bucket. If your organization can't keep those leftovers, contact your Anthropic account team. The exception is when you're deleting the storage destination, the step that ends Anthropic's use of the bucket.